**`app.registerTool` and the `onlisttools` / `oncalltool` handlers**

`app.registerTool` and the handler pair `onlisttools` and `oncalltool` are the two ways that the MCP Apps SDK offers for registering app tools, the tools that let Claude change what an open MCP App shows. Both are used in the script of a view, meaning one rendered instance of the app's UI in Claude. `app.registerTool` describes a tool's input with a schema library such as zod. The two handlers work with JSON Schema that the developer writes by hand. App tools aren't available in every organization or conversation.